Golfers keep asking a tee time booking assistant whether it is raining at the course. The developer has a weather lookup ready and mentioned it in a paragraph of the prompt, which gives Claude no structured way to call it.

The Claude Messages API takes such a function as a user-defined client tool, one that the developer's application runs. It goes in the request's `tools` parameter as an object with three fields, shown here in Python:

```python
tools = [
    {
        "name": "get_weather",
        "description": "Get the current weather for a given location.",
        "input_schema": {
            "type": "object",
            "properties": {
                "location": {
                    "type": "string",
                    "description": "City and state, e.g. San Francisco, CA",
                }
            },
            "required": ["location"],
        },
    }
]
```

`name` identifies the tool. `description` is what Claude considers, together with the golfer's request, when deciding to call it. `input_schema` describes the arguments, here a required `location` string. The list is passed as `tools=tools` to `client.messages.create`.